**Code review: a Python cost helper for Claude API agent loops**

The submitted helper prices one response from Claude Opus 5.5 (`claude-opus-5-5`) in the Python SDK:

```python
def request_cost(response):
    usage = response.usage
    return (usage.input_tokens * 4.00 + usage.output_tokens * 20.00) / 1_000_000
```

**Cache tokens are missing.** The input price of $4.00 and output price of $20.00 per million tokens match the Claude Opus 5.5 list prices, but three counts are ignored. Write counts live under `usage.cache_creation`, which can be absent, so both default to 0. The read count also needs a fallback.

```python
def request_cost(response):
    usage = response.usage
    cache_writes = usage.cache_creation
    writes_1h = cache_writes.ephemeral_1h_input_tokens if cache_writes else 0
    writes_5m = cache_writes.ephemeral_5m_input_tokens if cache_writes else 0
    return (
        usage.input_tokens * 4.00
        + writes_1h * 4.00 * 2.0
        + writes_5m * 4.00 * 1.25
        + (usage.cache_read_input_tokens or 0) * 0.20
        + usage.output_tokens * 20.00
    ) / 1_000_000
```

**Do not generalize the read price.** On Claude Opus 5.5, $0.20 equals 0.05x the input price. That ratio varies between models, so supply each model's own cache-read price.

**Top-level totals can be incomplete.** If any caller enables compaction or the advisor tool (a beta feature for consulting a second model), part of the token usage is reported only in `usage.iterations`. The helper would then have to add up those entries and apply the advisor model's rates to `advisor_message` entries.

**Log the cache-read share.** Most input in an agent loop should be served as cache reads. Record `cache_read_input_tokens` alongside `input_tokens` plus `cache_creation_input_tokens`. A low share is the signal to verify that caching is engaged and that requests keep a stable prefix.